An organization admin who has just finished an `org:admin` sign-in and now wants Terraform to apply an `anthropic_beta_agent` has the wrong profile active. The beta `anthropics/anthropic` provider needs a workspace login for Managed Agents resources on the Claude API. With no such login on the machine, `ant auth login --profile default` makes one. Otherwise the previously active profile is restored, or another workspace login if there was none or it was `admin`, using `ant profile activate <profile>`.